**Getting all organization rate limits in one page**

A single response can hold every remaining matching rate-limit entry for your organization, and that is what the Claude API delivers when you set no page size on `GET /v1/organizations/rate_limits`. In that case the pagination cursor `next_page` comes back as `null`. To receive smaller pages, choose a maximum between 1 and 1000 items and send it as the optional `limit` query parameter.